Before starting a year of zebrafish experiments, a developmental biologist has a dozen vague worries and no way to tell which deserve attention first.

Phase 1 of the Adversity Response Planning skill in Anthropic's Bio-Research plugin, called Anticipate Failure Modes, sorts such worries. The researcher lists likely adversity scenarios in five categories: technical failures (the method doesn't work, the signal is too low), biological surprises (the system behaves unexpectedly), competition (being scooped), resource issues (funding, equipment, access) and timeline pressures (the work takes longer than expected). Each scenario then gets three ratings: likelihood (Low/Medium/High), impact if it happens (Low/Medium/High) and when it might surface (early/mid/late).

The ratings matter because Phase 2 works on the failure modes marked high in likelihood or high in impact. His dozen worries become a rated list that shows where to plan.